Messages leave Priya's virtual auction app without trouble, but she has not yet written anything to show what bidders type back. She also wants each line labelled with its author and marked if it was sent privately.

The Zoom Video SDK for Web delivers incoming messages through the `chat-on-message` event. According to the chat guide in the Zoom plugin for Claude, the listener is registered on the main `client`:

```javascript
client.on('chat-on-message', (payload) => {
  const { id, message, sender, receiver, timestamp, isPrivate } = payload;
  console.log(`[${sender.name}]: ${message}`);
  if (isPrivate) {
    console.log('(Private message)');
  }
});
```

The payload carries six fields. `id` identifies the message and `message` holds its text. `sender` is `{ userId, name, avatar }`, while `receiver` is either `{ userId, name }` or `'everyone'`. `timestamp` is a Unix timestamp, and `isPrivate` is a boolean, which gives Priya her marker.